"Browse extensions" is the button in Claude Desktop that opens the directory of desktop extensions, which are packaged local MCP (Model Context Protocol) servers. It is found under Settings > Extensions, and the directory shows Anthropic-reviewed tools. After picking one, the user clicks "Install" and fills in any required settings, such as API keys. From then on the extension is automatically available in conversations.